**Budgeting cache breakpoints before building a threaded agent**

*Planned layout: one breakpoint on `tools`, one on `system`, plus the top-level `cache_control`. How many are left for new messages on each turn of a Claude message thread?*

One. A Messages API request with `thread` (beta header `message-threads-2026-08-12`) can carry at most 4 `cache_control` breakpoints. The top-level `cache_control` uses one slot. The breakpoints on the create request's `system` and `tools` count again on every continue request, although a continue request doesn't send those fields. That makes three, which leaves a single breakpoint for the new message blocks.

Breakpoints on messages that the thread stored on earlier turns do not count, so they don't pile up as the conversation grows. Adding two block-level breakpoints to that continue request would make five, and the API would return a 400 error with the code `thread_unsupported_request`.